**A CVP tier does not cover client work by itself**

A Cyber Verification Program (CVP) tier, whether Defense Access, Red Team Access, or Specialized Access, is not enough on its own for a security firm's work on behalf of clients. The firm needs two things from Anthropic: the CVP tier and an approval for external use. That approval is usually for a managed service.